An event organizer is preparing a room of borrowed Mac, Linux and Windows laptops. Some have an old serial-port library installed, others have none, and she fears each machine will need fixing before it can even see a plugged-in board.

The m5-onboard skill, part of the cwc-makers plugin in Anthropic's claude-plugins-official repository, avoids this by bundling its own copy. A pinned pyserial 3.5, licensed BSD-3-Clause, about 500 KB and pure Python, is vendored under `onboard/scripts/vendor/`, with the same tree on macOS, Linux and Windows. Every script that imports `serial` calls `vendor_path.ensure_on_syspath()` before its first third-party import, which prepends `scripts/vendor/` to `sys.path`. The vendored copy therefore resolves whatever is installed system-wide, and port enumeration and REPL I/O work on a fresh clone with no pip step.